**Q: How does the advisor tool in Claude split work between models, according to the Delight.ai team?**

Clara Park, a software engineer on Sendbird's AI/ML team who works on Delight.ai's customer support agents, described it in Anthropic's Delight.ai case study. In her account, a faster, cheaper model does the work from start to finish. When that model runs into something too complex to figure out on its own, it pauses and consults Opus, which gives it a plan or a correction. The cheaper model then keeps going with the task. Park stressed that Opus is not involved in every response: "Opus only steps in at the hard moments, not for every response."